# Postmortem: A Timestamp That Cancelled Claude Prompt Caching

**Background.** A Python service answers questions about a long equipment manual with `claude-opus-5-6`. Every request repeats the manual in its system prompt, which is the kind of large recurring context where prompt caching on the Claude API can reduce costs by up to 90%. The service used automatic caching:

```python
response = client.messages.create(
    model="claude-opus-5-6",
    max_tokens=16000,
    cache_control={"type": "ephemeral"},
    system=system_prompt,
    messages=[{"role": "user", "content": question}],
)
```

With `cache_control` at the top level, nobody marks a block by hand. The last cacheable block in the request is selected automatically.

**What changed.** An engineer began building `system_prompt` with the output of `datetime.now()` on its first line, above the manual.

**How it surfaced.** The value of `response.usage.cache_read_input_tokens`, which counts tokens served from cache, stayed at zero across repeated requests.

**Cause.** Caching is a prefix match: the opening portion of a request must be identical, byte for byte, to what was cached. A change anywhere in that prefix invalidates everything after it, and the size of the change is irrelevant. The timestamp was a few characters long, but it sat in front of the entire manual and differed on every call. The automatic block selection was working as designed and could do nothing about a prefix that never repeated.

**Actions taken.**

1. The timestamp was removed, and the system prompt is now frozen: the same text goes out on every request.
2. Reviewers now ask where volatile content sits in a request, because each edit discards the cached material that follows it.
3. Any tools added to this service must be listed in a deterministic order, since a varying tool set also breaks the match.